# What removal does: a comparison table

Taking something away has different results depending on what it is. The table applies to Claude Managed Agents resources synced with `ant apply`, in Anthropic's `ant` CLI 2.18.0 or later.

| What you remove | Result |
|---|---|
| A `metadata` key in a resource's file | The key is removed. |
| A key inside a field, such as a toolset's `default_config` or its `permission_policy` | Unreliable. The apply can report no change and keep the old value. |
| A vault, using `--prune` | The vault is archived, which purges its secrets. |
| A credential, uploaded file or session | Not something `ant apply` manages. |

**Nested keys.** The second row has a delayed hazard. Once the key is gone from the file, any other update to that resource can reset it to its default, and the plan does not display the reset. Replacing the value with `{}` is no substitute. State the complete value you want, including when that value is the default:

```yaml
tools:
  - type: agent_toolset_20260401
    default_config: {permission_policy: {type: auto}}
```

**Vaults.** A vault stores credentials, but its file describes the container alone: `display_name`, plus optional `metadata`. Applying the file creates or renames the vault. The credentials are added separately, with `ant beta:vaults:credentials create` or through an SDK, and `ant apply` neither reads nor diffs them. The repository therefore holds no copy of the secrets, and re-applying a vault file after a prune cannot bring purged credentials back. A coding agent working on someone's behalf does not add `--prune` on its own initiative.